**Which secrets sit outside our key, and could someone read them through the API?**

Two kinds on Claude Platform are both write-only and encrypted with Anthropic's key instead of your customer-managed encryption key (CMEK). The first is vault credential values in Claude Managed Agents (beta), such as OAuth tokens and client secrets. The second is the request header values configured on an OpenTelemetry destination. Write-only means that you can set the value, but API responses never return it, so a read call won't expose either one. Organization webhook (beta) signing secrets are handled differently: your key encrypts them if your Default Workspace uses a key.